**Q: Once I finish setting up the Litigation Counsel Plugin from claude-for-legal, is my profile basically locked in as I first described things?**

No. The practice profile in the Litigation Counsel Plugin (`litigation-legal`), part of Anthropic's claude-for-legal repository, is not static. It is the house-level file that captures risk calibration, dispute landscape and house style, and it lives at `~/.claude/plugins/config/claude-for-legal/litigation-legal/CLAUDE.md`. According to the plugin's README, the profile improves as you use the plugin. The mechanism is feedback from the skills themselves: when an output relied on a default that you should tune, the skill tells you so. That notice points you to the part of the profile worth adjusting.